An agent on the Claude API can lose task-critical state after compaction (the server-side step that summarizes a conversation and continues) if its developer supplied a short custom prompt expecting it to supplement the built-in one. Custom text takes the place of the default summarization prompt entirely. It therefore has to spell out the state the task depends on, covering what the default would have retained. The field that carries this replacement prompt is `instructions`.